**Design note: one table for Claude Tag rule history**

*Goal.* An internal dashboard stores the proxy rule events that the Activity Feed records for Claude Tag Bundles. A proxy rule is either a domain entry or the hosts and paths that get a Bundle credential. The Claude Tag API is in beta for Claude Enterprise organizations only, and the feed records changes only while the Compliance API is on.

*One schema for both kinds of rule.* The rule events of a credential have the same fields as those of a domain entry, so a single table serves both. Its columns are `rule_id`, `hosts`, `hosts_truncated`, `ports`, `ports_truncated`, `methods`, `path_pattern_count` and `action`.

*Host lists are always shown with their flag.* The `hosts` field of `ccr_agent_proxy_rule_created` and `ccr_agent_proxy_rule_updated` carries the entry's hosts. When a long list was cut, `hosts_truncated` is `true`, and the dashboard labels that row as partial. Organizations that use a customer-managed encryption key, or couldn't be checked for one, get an empty `hosts` field regardless of the change, so an empty cell is never displayed as "hosts removed".

*No column for path text.* `path_pattern_count` is a number: how many path patterns the rule has. No rule event holds the text of a path pattern or path prefix, which leaves nothing to store.

*A separate lookup for current paths.* Since a reworded pattern or prefix can't be detected from consecutive events, the detail view reads the domain entry or the credential and shows that text as current, not historical. The exception is a read-only credential, whose paths appear only in claude.ai. For those rows the dashboard tells the user to look there.